The record for a mining company is finally gone from a geology-report assistant, and the company's IT lead messages the vendor: can they drop the storage they supplied, destroy the key, and revoke the outside permissions tonight?

The vendor should say not yet. On Claude Platform, deleting the user profile of an Enterprise Frontier Safeguards (EFS) customer isn't a signal to discard what the customer holds. Archiving the linked workspace detached the bucket, but the mining company still keeps three things: the bucket, any key, and Anthropic's access to both. The guidance on changing or stopping use of a bucket describes this. If the company wants to remove that access, the vendor talks to its own Anthropic account team before the company does so.